Members of an active Model Context Protocol (MCP) group did not have to reorganize their routine when Working Groups and Interest Groups were formally defined. Carrying on as before was enough for an active group to satisfy the new expectations with ease, and no major shift in daily work was proposed. That was the backward compatibility position of SEP-1302, created on 2025-08-05 and now preserved with Final status as a historical record; it also laid out a migration path for all groups.